The response usage fields of the Claude API reveal whether a prompt was cached. `cache_creation_input_tokens` counts tokens written to the cache, and `cache_read_input_tokens` counts tokens read from it. Java and PHP name them `cacheCreationInputTokens` and `cacheReadInputTokens`; C# and Go use `CacheCreationInputTokens` and `CacheReadInputTokens`. Zero in both means no caching took place, likely because the prompt is under the model's minimum cacheable length. The API handles such a prompt uncached, even one marked for caching, and raises no error.

```python
print(response.usage.model_dump_json())
```

This Python line prints the usage of a Messages API `response`.